**We use Go and Java, and I can't find a type for the server-evaluated `auto` policy in Claude Managed Agents. Which SDK versions have it?**

Each typed SDK has a type for the `auto` permission policy, starting at these releases:

| SDK | Version | How to set it |
|---|---|---|
| Go | 1.72.0+ | `OfAuto: &anthropic.BetaManagedAgentsAutoPolicyParam{}` in the `PermissionPolicy` union |
| Java | 2.63.0+ | `.permissionPolicy(BetaManagedAgentsAutoPolicy.builder().build())` |
| PHP | 0.48.0+ | `permissionPolicy: BetaManagedAgentsAutoPolicy::with()` |
| C# | 12.48.0+ | `PermissionPolicy = new BetaManagedAgentsAutoPolicy()` |

If the type is missing, check whether your Go SDK is below 1.72.0 or your Java SDK is below 2.63.0. On an older release, either upgrade or build the request via cURL or `ant`, where the policy is written `{"type": "auto"}`.